**On our project, work on release branches looks very different from work on feature branches. Does a single set of Claude Code instructions have to cover both?**

It doesn't have to. Project instructions for Claude Code live in CLAUDE.md, a file Claude automatically pulls into context at the start of a new conversation. Anthropic's guide "Scaling agentic coding across your organization" suggests considering branch-specific CLAUDE.md content that reflects the current development focus. The suggestion carries a condition: it applies to projects with significantly different development patterns across branches, and the guide names feature branches and release branches as examples. Its general recommendation remains a CLAUDE.md in the repository root, committed to the main branch.